**Questions and answers: creative and productivity partners in Claude Marketplace**

*How many partner agents and products does Claude Marketplace have?*
As of November 4, 2026, Anthropic put the number at over 25. It gave that figure in the Claude changelog while announcing new additions to Claude Marketplace, its catalog of partner tools and services for teams using Claude.

*What kinds of work did the additions cover?*
They spanned four areas: security, developer infrastructure, creative, and productivity.

*Which new listings were for marketing and creative work?*
Anthropic named three on November 4, 2026: AirOps, Runway, and Webflow.

*Which were for productivity?*
Four were named in the same announcement: Asana, Glean, monday, and Zoom. Anthropic wrote monday in lowercase.

*Was Webflow grouped with the infrastructure listings?*
No. Anthropic placed Webflow under marketing and creative work, alongside AirOps and Runway.

*Where did Glean and Zoom go?*
Both were listed for productivity, together with Asana and monday.

*Does "over 25" refer only to the new listings?*
It does not. The figure described the total number of partner agents and products in Claude Marketplace after the November 4, 2026 additions. The seven creative and productivity partners named that day, AirOps, Runway, Webflow, Asana, Glean, monday, and Zoom, count toward that total.